**Spotted the same server tool charged twice for one user question. How?**

*Claude refused midway, our handler threw away the partial output, and we asked a second model fresh.*

Discarding the partial output is the likely cause. On the Claude Messages API, any retry after a refusal that doesn't continue the response can run the server tools again and bill them again. The same risk applies to a retry sent without a fallback credit token.

The fallback credit beta (`fallback-credit-2026-07-01`) offers a way around it. When the refusal's `stop_details` has `fallback_has_prefill_claim` set to `true`, add the refused `content` as a final assistant message (minus tool calls with no result, trailing whitespace trimmed) and include `fallback_credit_token`. The tools that already ran aren't repeated.